During review of a pull request for a library's catalogue-tools helper, a teammate flags a colon in front of the quoted model name as a likely typo and suggests deleting it.

The colon is intentional. `:"claude-opus-5-6"` is a Ruby Symbol, quoted because the name contains hyphens. When defining an agent for Claude Managed Agents, the Ruby SDK's beta method `client.beta.agents.create` accepts the model as a Symbol. It sits beside the other keyword arguments, namely `name:`, `mcp_servers:` for MCP (Model Context Protocol) servers and `tools:`.

```ruby
agent = client.beta.agents.create(
  name: "Catalogue Helper",
  model: :"claude-opus-5-6",
  mcp_servers: [
    {type: "url", name: "github", url: "https://api.githubcopilot.com/mcp/"}
  ],
  tools: [{type: "mcp_toolset", mcp_server_name: "github"}]
)
```

Agents are persistent, so this call belongs in setup code. The reviewer's more useful check is that `agent.id` gets stored and that the create call stays out of the request path.